**Does the research-agent demo in claude-agent-sdk-demos have anything built in for industry trends, and where would I find it?**

Yes. The research-agent demo in Anthropic's GitHub repository anthropics/claude-agent-sdk-demos ships with a slash command, `/market-trends <industry>`, whose job is to research current market trends in a specific industry or domain. You supply the industry as the argument after the command name. Its definition is a Markdown file at `research-agent/.claude/commands/market-trends.md`, so that file is the place to read exactly what the command asks of the agent. The demo itself is a multi-agent research system that coordinates specialized subagents and produces PDF reports with data visualizations.